`spinnerVerbs` is a setting in Claude Code, Anthropic's agentic coding tool for the terminal, that makes the spinner verbs customizable. It was added in version 2.1.23. That version also changed what Bash commands display: they show the timeout duration alongside the elapsed time.